**Q: How would I prove that the certificate authority our cluster uses is the same one registered for our Claude Enterprise MCP tunnel?**

Compare fingerprints. Print the fingerprint of the CA that your install uses, then check it against **Certificates** on the tunnel's page in claude.ai. An Owner or Primary Owner reaches that page through **Organization settings > Tunnels**. If the CA isn't active there, Anthropic rejects the proxy's certificate, and the MCP tunnel proxy writes `tls handshake failed` for each request. A single such line during a reconnect is expected, so make this comparison when the message keeps repeating. For research preview tunnels, the procedure applies only from release 3.0.0 on.